**`output_config.effort requires a model that supports per-turn effort; this model does not`**

This 400 error means that a per-message effort change was sent to a model lacking the feature, such as Claude Fable 5. Per-message effort is the Claude API beta that changes effort mid-conversation with a `system` message. Amazon Bedrock words the failure differently: there, unsupported models return `Extra inputs are not permitted`, and Claude Opus 5 returns that same text.